Creating a thread, finding one and adding a comment to one are the actions in the tool names `allo_create_thread`, `allo_find_thread` and `allo_add_thread_comment`. Getting conversation items appears in two further names, `allo_get_conversation_item` and `allo_batch_get_conversation_items`. All five tools come with Allo, the plugin that its Claude marketplace listing calls an AI-powered sales communication connector.